Prompt evaluation is the automated testing of prompts. In Claude Academy's course Claude with Google Cloud's Vertex AI, evaluation leads into prompt engineering, which is the practice of improving a prompt you have already written to get more reliable, higher-quality outputs. One example of a prompt engineering practice that follows from evaluation is structuring a prompt with XML tags.